**Q: Hand-writing JSON in the shell is painful. Can the `ant` CLI send Claude a schema-constrained request some other way?**

It can take the request body as YAML. Run `ant messages create` with a heredoc and supply `model`, `max_tokens`, `messages` and `output_config.format`. For structured outputs, which make Claude's response follow your JSON schema, the format needs `type: json_schema` and a `schema:` key:

```bash
ant messages create <<'YAML'
model: claude-opus-5-6
max_tokens: 1024
messages:
  - role: user
    content: >-
      Extract the key information: John Smith wants to schedule a demo.
output_config:
  format:
    type: json_schema
    schema:
      type: object
      properties:
        name: {type: string}
        demo_requested: {type: boolean}
      required: [name, demo_requested]
      additionalProperties: false
YAML
```

Writing the schema in YAML doesn't change the rules, so keep `additionalProperties: false` on every object. Claude's JSON comes back in the text content block of the response.